**Q: My script loops over a folder of PDFs and dies the moment it hits a broken one. How do I make it log the failure and keep going?**

Put the `try/except` inside the loop, around each file. The pdf skill's reference in Anthropic's anthropics/skills repository does this in `batch_process_pdfs(input_dir, operation='merge')`. It gathers the files with `glob.glob(os.path.join(input_dir, "*.pdf"))`, records each success with `logger.info`, and on an exception records the failure with `logger.error` and calls `continue`. One bad PDF therefore produces an error message while the rest of the batch still runs. This excerpt is the loop from the merge operation, where `writer` is a pypdf `PdfWriter` and `logger` comes from Python's `logging` module:

```python
pdf_files = glob.glob(os.path.join(input_dir, "*.pdf"))

for pdf_file in pdf_files:
    try:
        reader = PdfReader(pdf_file)
        for page in reader.pages:
            writer.add_page(page)
        logger.info(f"Processed: {pdf_file}")
    except Exception as e:
        logger.error(f"Failed to process {pdf_file}: {e}")
        continue
```